**An unknown CA on an MCP tunnel**

Suppose a certificate authority (CA) appears under **Certificates** for a Claude Enterprise MCP tunnel and no one can explain it. Revocation by an Owner doesn't finish the job. A single entry matching a CA that an install lost counts as explained, provided its key couldn't be exposed. For a CA that remains unaccounted for, revoked or not, also follow the procedure to respond to a compromised tunnel. Research preview tunnels use this guidance from release 3.0.0 onward.